**Review comments on a C# pull request: "Port agent tool overrides to per-tool types"**

This pull request updates a C# service that defines an agent in Claude Managed Agents. Its toolset, `agent_toolset_20260401`, has no `default_config` (the settings shared by all tools), and its `configs` list of per-tool overrides now holds this entry:

```csharp
new BetaManagedAgentsWebFetchToolConfigParams { Enabled = false }
```

**Comment 1: approved.** The construction is right. C# belongs with Go, Java and PHP to the SDKs in which an override must be created from its own tool's type, so code from the period of a single shared config type has to be rewritten this way.

**Comment 2: sibling repositories.** Our Java and PHP services need the equivalent change. Java writes `.addConfig(BetaManagedAgentsWebFetchToolConfigParams.builder()...build())`, and PHP writes `BetaManagedAgentsWebFetchToolConfigParams::with(enabled: false)`. The Ruby job can stay as it is, since its hashes use only `name`, `enabled` and `permission_policy`, a shape that still works in Ruby, Python and TypeScript.

**Comment 3: please decide.** Disabling `web_fetch` says nothing about how the remaining tools are approved. With no policy set, the agent toolset falls back to `always_allow`, which means `bash`, `write` and the rest execute automatically. The custom tool defined in this service has the same default: its calls arrive at our application marked `allow`, and our code runs them. If that is intended, say so in the description. Otherwise set a `permission_policy`; `auto` is the recommended one for the agent toolset.

**Comment 4: omission.** `web_search` has no override and is therefore still enabled. Add an entry for it unless the job needs search.